**Deployments that target a self-hosted environment**

A Claude Managed Agents (beta) deployment pointed at a `self_hosted` environment, where tools run on your infrastructure, obeys the same resource rule as a session on that environment. It accepts `memory_store` resources and rejects `file` and `github_repository` resources. The Console's deployment form does not offer memory stores for these deployments, so attach them with the API or an SDK.